The Operations Command Center dashboard is published by the `morning-plant-pulse` skill, part of Anthropic's Claude for Manufacturing plugin, without an approval gate. Publishing writes to the user's own Claude artifact store, not to M365 or any system of record, and the page stays private until the user shares it. The `## Dashboards` line on the Open work page, which holds the dashboard's URL, is written without a gate for the same reason. The skill tells Claude never to say that page was saved unless `saved` returned ok in the current run.